**Automating a form question that an MCP server keeps asking (macOS/Linux)**

An MCP server called `issue-tracker` asks for a project key in a form again and again, and a script should reply in the user's place. On macOS or Linux, the script goes in the project at `.claude/hooks/answer-project-key.sh` and needs `chmod +x` to become executable. Claude Code then has to be told when to run it, through this settings file entry:

```json
{"hooks": {"Elicitation": [{"matcher": "issue-tracker", "hooks": [{"type": "command", "command": "${CLAUDE_PROJECT_DIR}/.claude/hooks/answer-project-key.sh", "args": []}]}]}}
```

That entry is a command hook on the `Elicitation` event, with the server's name as the matcher.